**Q: I keep seeing Tines listed among the companies that build on Claude. What does it actually do?**

Tines is a workflow orchestration and automation platform for security and IT teams, who use it to build, run and monitor their most important workflows. Anthropic's customer case study describes Tines as a medium-sized software company located in Europe, with AWS as its partner. Tines uses Claude in Amazon Bedrock, the route through which Claude is offered on Amazon Web Services. Its purpose in doing so is to make complex automation accessible to non-technical users while maintaining enterprise-grade flexibility and security. The case study calls Claude a foundational part of the Tines platform.